Which signal should production code trust when edited history invalidates a Claude thinking block? On models with preserved thinking, such as Claude Mythos 5.1 and Sonnet 5.5+, the wording of the 400 in `error` mode ranks last, and its closing diagnosis sentence is sometimes absent. One step higher is the `anthropic-thinking-prefix-mismatch` header, which is unpublished and may change or stop without notice. The most reliable signal, and the one the Claude API treats as its contract, is a response body field sent under the `thinking-binding-controls-2026-08-01` beta header: `input_transformations`.